Whatever you pass explicitly to the constructor wins over the surrounding environment when the SDK client for Claude Models on Google Cloud (Anthropic managed) picks a credential. It looks for a token provider, then for a Google credentials object, and stops at the first match. A Python client created with neither, as below, falls through to the last choice, Application Default Credentials (ADC):

```python
from anthropic import AnthropicGoogleCloud

client = AnthropicGoogleCloud()
```